**Figures that also appear in a memo**

An analyst is drafting an investment memo and a short slide deck, and both quote numbers from an Excel model that an agent delivered as a file. He asks how those quoted cells are supposed to be set up in the workbook.

The xlsx-author skill in the earnings-reviewer plugin of Anthropic's financial-services repository has a rule for this. It tells Claude to use named ranges, cells given a name, "for any value referenced from a deck or memo." The condition is that a deck or memo refers to the value. The rule is one of the skill's conventions, which mirror the `audit-xls` skill and apply when Claude writes a `.xlsx` file in a headless managed-agent run. A revenue figure cited in his memo should therefore have its own named range.